**Q: Our users applied their Claude Desktop configuration themselves, in the app. Where do I set the allowed SSH hosts, and can I write "none" to shut SSH off?**

Claude Code has its own `sshHostAllowlist` setting. On devices where users applied the configuration locally, deploy the list in a Claude Code managed-settings file or OS policy. To turn SSH off there, use an empty list:

```json
{
  "sshHostAllowlist": []
}
```

Don't write `"none"`. In Claude Desktop 20.10192.0 or later, a word in place of the list counts as the name of a host, so `"none"` is read as a host called none.